**Checking which eval tasks would notice a break**

To see whether its eval would detect damage from a change, the as-tool plan for the support-desk example in Anthropic's single-agent-loop-kit matches eval tasks against seven ways things could break: a dropped handoff, a lost rule, a shortcut, a wrong pick, an unwanted write, a lost thread and an unhappy path. The word "none" flags a gap that should be raised, as it did for a serial number that does not exist. The plan calls this table the break map.